**Proposal: Adopt the Anthropic Terraform Provider for Claude Platform Resources**

**Request.** Approve moving our Claude Platform resources into Terraform with the Anthropic Terraform provider.

**What we gain.** The provider manages Claude Platform resources as code. That includes organization resources and Claude Managed Agents resources such as agents and environments. An edit to an agent would then follow the path that our other infrastructure already follows: a review, a plan and an apply.

**Risk 1: the provider is in beta.** Resource types and their arguments may change while the beta lasts.
*Mitigation:* we commit the Terraform lock file to the repository, so such changes reach our configuration at a time we pick.

**Risk 2: a provider can see our credentials.** A Terraform provider runs with access to our Anthropic credentials, and one installed from an unofficial address could read them.
*Mitigation:* reviewers accept exactly one source address, the only official one, and reject any other spelling:

```hcl
terraform {
  required_providers {
    anthropic = {
      source = "anthropics/anthropic"
    }
  }
}
```

**What we need first.** Engineers who run the provider need Terraform 1.11 or later and the `ant` CLI. Because our plan includes Managed Agents resources, our organization must also have access to Claude Managed Agents.

**First milestone.** One repository holds the block above and a committed lock file, and one agent and one environment are created through a reviewed apply.